"Why are the arguments always empty?" asks the developer of a restaurant booking assistant. His code streams responses from the Claude API, reads the tool call as soon as it appears, and finds nothing but `{}` where the party size and date should be.

He is reading a placeholder. When a `tool_use` content block (Claude's request to call a tool) streams, the first event, `content_block_start`, carries `input: {}`. The real arguments come afterward in a series of `input_json_delta` events, and each of those holds one string fragment in its `partial_json` field.

The fix is to ignore the empty object, join the `partial_json` fragments in order, and parse the result once the block closes at `content_block_stop`. This holds for standard tool-use streaming and also for fine-grained tool streaming, where a tool sets `eager_input_streaming` to `true`.